An administrator at a publishing house removed Claude's ability to open web pages in tasks, because editors found fetched text cluttering their drafts. Soon editors report that links don't open in quick conversations either, and the developers ask to keep the ability for their coding work.

In Claude Desktop on third-party (3P), `disabledBuiltinTools` and `builtinToolPolicy` apply in Chat the same way they do in tasks and Code sessions. Adding `"WebFetch"` to the disabled tools therefore removes web fetch from Chat conversations too. That doesn't hold if Web Fetch is routed through the organization's own MCP server.

The developers' request fits an exception to the rule: an entry for a web tool can leave Code out, or cover Code alone. An entry that leaves Code out keeps web fetch in Code sessions while it stays removed from tasks and Chat.